**Working with code spread over several GitHub repositories**

If the code you want to discuss with Claude is split across more than one GitHub repository, you can bring several of them into the same private Claude project for broader context. What limits this is Claude's context window, which the selected files and folders have to fit inside. Each repository is added to the project's knowledge using the GitHub integration.